Acting in exactly one workspace is the test that a Claude API credential must pass before the beta `anthropics/anthropic` Terraform provider can use it for Managed Agents resources. A person passes it by running `ant auth login` plainly. A federation profile passes when its scope is `workspace:developer`. An API key passes if it is workspace-scoped, or, from provider 0.2.0, if it is unscoped, isn't an Admin API key, and the provider block names the workspace through `workspace_id`.